**I installed the same plugin from two marketplaces and both say "enabled", but only one set of hooks fires. Is that a bug?**

No, that is how Claude Code handles two plugins that share a manifest name (the `name` value in the plugin's manifest) and come from different marketplaces. After you install and enable both, `/plugin` lists each of them as enabled, yet Claude Code leaves out the hooks belonging to one copy. So an "enabled" label in `/plugin` is no proof that a plugin's hooks are running when a same-named plugin from another marketplace is also on. In Claude Code v2.1.296 or later, a note on the **Errors** tab of `/plugin` tells you which copy lost its hooks.